Inference hooks are Claude Enterprise's mechanism for inline policy enforcement. Before Claude acts, Anthropic asks an AI security server for an allow or deny verdict on governed prompts, on tool calls if **Validate tool calls** is on, and, in beta, on the details of some uploaded files. The AI security server is an HTTPS service. The organization or its security vendor operates it, and developers build it to evaluate each request that arrives.